**Handover note to a new organization owner in Claude Enterprise**

Welcome to the role, Tomás. People will ask you for Enterprise Admin API keys, the secrets that programs use to manage and report on our Claude Enterprise organization, so here is what you can and can't issue.

Only two roles create these keys: primary owner and organization owner. The primary owner may select any scope (a scope is one permission on the key). As organization owner you may select Compliance API scopes only, and only on a key for our own organization. Send every other request to the primary owner.

The keys you make will therefore hold nothing but Compliance API scopes. Such a key is also called a Compliance Access Key, so expect to hear both names. The Compliance API must be enabled before you create one.

The steps in claude.ai:

1. Ask the requester for the full list of scopes. A scope can't be added to the key afterward.
2. Sign in and go to **API** under **Organization settings** (https://claude.ai/admin-settings/api-access). Look for the **Keys** section.
3. Click **Create key**, give the key a name, and select the scopes.
4. Click **Create**. A key with the `delete:compliance_user_data` scope needs a second click, on **Confirm and create key**.
5. Copy the secret into our secrets manager before you leave the screen. It starts with `sk-ant-api01-`, and claude.ai shows it in full only once.

A key created on that page works for our organization alone.